Tomás, an Owner of a Claude Enterprise organization, plans to stop the status boards that engineers publish from Claude Code from fetching live data. The marketing team never touches a terminal, but they build similar live pages while chatting with Claude on claude.ai. Tomás expects his change to leave their pages alone.

It won't. Both kinds of page are artifacts, and their requests for fresh data through MCP connectors are connector calls. The **Enable artifact connectors** toggle, found under **Organization settings > Capabilities** in claude.ai and controlled by Owners on Team and Enterprise plans, governs connector calls from artifacts published by Claude Code and also from artifacts created in claude.ai conversations. Turning it off therefore reaches marketing's pages as well as engineering's, so Tomás talks to both teams first. The toggle is separate from the **Artifacts** toggle that turns artifacts on or off.